Publishing to the organization's library is a Claude feature that lets members take a skill or plugin they built and publish it to a library shared by their organization. Anthropic announced the feature in the claude.com changelog. At the time of that announcement it was generally available on the Team plan, and Anthropic said it would come to the Enterprise plan on September 18.